A bike-repair shop's intake tool, written in Python, turns customer notes into work orders. Its code keeps a hand-written JSON schema next to a class with the same fields, plus glue that loads and checks each reply. The two definitions keep drifting apart.

The Python SDK for Claude Platform lets one Pydantic model do the whole job. The recommended method for JSON outputs, the structured outputs feature that makes responses follow a schema, is `client.messages.parse()` with the model passed as `output_format`:

```python
from pydantic import BaseModel
# ...


class WorkOrder(BaseModel):
    bike_type: str
    problem: str
    rush_requested: bool


client = Anthropic()

response = client.messages.parse(
    model="claude-opus-5-6",
    max_tokens=1024,
    messages=[
        {
            "role": "user",
            "content": "Extract the work order: road bike, chain skips, needed by tomorrow.",
        }
    ],
    output_format=WorkOrder,
)

print(response.parsed_output)
```

The SDK transforms the model's schema, sends it as `output_config.format` and validates the response. The parsed `WorkOrder` is returned in `response.parsed_output`.